**Q: My captured Claude requests are a mix: some `enabled`, some `between_tools`, some `disabled`, some with no thinking key. How should a replay script normalize them before measuring dropped thinking blocks?**

Map all four cases to `adaptive`. Rewrite `enabled`, `between_tools` and `disabled` to that type, and give keyless requests `{"type": "adaptive"}`. None of these rewrites changes the verdict of the preserved-thinking check, which compares `system`, `tools` and `messages` against what produced each thinking block. On Claude Fable 5.2, a request without the `thinking` key already runs with adaptive.

```json
{"thinking": {"type": "adaptive", "block_binding": {"prefix_mismatch_behavior": "drop_block"}}}
```

The rewrite also avoids errors: `enabled` is a 400 on Claude Fable 5.2, Claude Sonnet 5.5's `between_tools` rejects `block_binding`, and `disabled` with it fails on every model. Send the `thinking-binding-controls-2026-08-01` beta header too.